On 2025-01-15, guidance for writing Claude Code slash commands had its first release, with 10 simple command examples, a reference for frontmatter fields and coverage of basic command fundamentals. The release note said it was ready for plugin-specific patterns to be added. That release was v0.1.0 of the command-development skill in the plugin-dev toolkit, found in the anthropics/claude-plugins-official repository.